**Q: C# dev here. Which flag lets `MaxTokens` go past 128,000 on a Claude batch, and is Sonnet 5.6 fine?**

Send the beta header `output-300k-2026-03-24`. It turns on extended output, which exists only on the Message Batches API and lifts a batch request's cap from 128,000 to 300,000 tokens. The field is `MaxTokens` in C# and Go, `maxTokens` in Java and PHP, and `max_tokens` elsewhere.

Claude Sonnet 5.6 is not fine. On that model, and on Claude Opus 5.6, a request for more than 128,000 output tokens fails even when the header is present. The error might stay hidden until the batch ends. Choose a model that has a batches ceiling in the output limits table, such as Claude Opus 5.5.